**Repeat calls to an async tool**

A repeat call happens, rarely, when Claude invokes the same async tool a second time and ignores the late result, which is the output delivered after the first call's running result. On the Claude API, tools whose second run would spend money or change something should be built so that this is harmless. One approach is to hand back the job already in progress, or the result stored from it, without launching the work anew.